Every time an account manager named Devon drafts a client reply with Claude for Outlook, he switches to another tool, copies the background information, and pastes it into the chat. The email he has open tells only part of the story, and Claude needs the rest.

Connectors address this gap. In the Claude for M365 add-ins (Excel, PowerPoint, Word, and Outlook), a connector links an external tool so that Claude has context beyond what is in the open file or email. Devon can see which ones are available by clicking the **+** button below the chat input and selecting **Connectors**.

If he signs in with his Claude account directly, connectors are enabled in his Claude settings. If his company connects through a third-party platform such as Amazon Bedrock, his connectors are the MCP servers that his admin configures.